Matching rows by a person's display name seemed fine until a construction firm hired a second Maria Lopez. The firm's developer is loading Claude events into its SIEM (the security information and event management system that gathers logs) and needs sturdier columns to line them up with VPN and login records.

`Activity` records from the Activity Feed of the Claude Compliance API offer five join keys:

- `actor.user_id`
- `actor.email_address`
- `actor.ip_address`
- `actor.user_agent`
- `created_at`

Four of them sit under `actor` and describe who acted and from where, and `created_at` is the record's timestamp. The developer maps each to the corresponding SIEM field, telling the two Marias apart by user ID or email address. The joined rows show resource events such as authentication or file uploads. They contain no prompt text or model responses, which the Activity Feed does not capture.